A procurement manager at a shipping company has been asked to list the ways the firm could get Claude through its existing AWS account. She expected one product and keeps finding several names.

Anthropic's on-demand webinar "Enterprise Transformation with Claude on AWS: Paths to Production" sorts them into four paths. Claude Platform on AWS offers the full Anthropic API, with AWS handling billing and sign-in. Claude on Amazon Bedrock is Claude served by AWS. Claude Enterprise in AWS Marketplace is the full Claude Enterprise product, with seats and usage billed through AWS. Claude Desktop on Amazon Bedrock is the desktop app pointed at the customer's own Bedrock.

Her list therefore needs four rows. The webinar is a pre-recorded rebroadcast of a 16 September session, featuring Jamal Arif of Anthropic and Ayan Ray of AWS.